Writing "Managed Agents" or "Claude Managed Agents" in full, in prose as well as in identifiers and file names, is required in one Anthropic sample project, where the acronym "CMA" is banned. That project also fixes the variable name for the Anthropic SDK client across its code and docs:

```
const client = new Anthropic()
```

Both rules come from the CLAUDE.md of the assistant-ui × Claude Managed Agents quickstart, in the `managed-agents/assistant-ui` folder of anthropics/claude-quickstarts.